Debugging an AI support agent, or fixing a knowledge base in real time, depends on operators being able to see why the AI acted as it did. One platform profiled in an Anthropic case study displays detailed reasoning for each AI action so that support teams can follow and monitor those decisions. This focus on explainable interfaces is part of how Kodif designs its Claude-powered support product.